Two checks come first when reviewing how a Claude API request turns on attribution for retrieved documents. Is attribution explicitly switched on? The default is off, so an omitted setting means no citations. Is the setting identical across all retrieved documents in the request? Mixing on and off is not allowed. The switch is the boolean `enabled` inside the `citations` object of each `search_result` block:

```json
{
  "type": "search_result",
  "source": "https://example.com/article",
  "title": "Article Title",
  "content": [{"type": "text", "text": "The actual content of the search result..."}],
  "citations": {"enabled": true}
}
```